Marisol runs engineering for a tutoring marketplace that books thousands of video lessons, and her dashboard keeps showing sessions as upcoming when they have already finished. Requests get repeated, notifications arrive late, and sometimes one service is down while the rest keep running. She wants a design that holds up under all three conditions.

The Zoom plugin, a partner-built Claude plugin for planning, building and debugging Zoom integrations, has a use case for this called "High-Volume Meeting Platform". It covers designing a distributed system that creates large numbers of meetings and keeps meeting state accurate under retries, webhook delay and partial outages. Marisol can find it in Anthropic's `anthropics/knowledge-work-plugins` GitHub repository at `partner-built/zoom-plugin/skills/general/use-cases/high-volume-meeting-platform.md`, where it lays out an architecture summary, core rules, concrete fallbacks and the conditions for using the pattern.